The office file server has spare capacity, so a landscaping company's developer plans to let Claude click through a quoting program there, with two plant supplier sites open alongside it.

That server is a poor host for the computer use tool on Claude Platform. The tool gives Claude screenshot, mouse and keyboard control, and the application runs each action in whatever environment the developer provides. Computer use has risks that standard API features don't, and they are heightened when the internet is involved.

Two precautions apply to this setup. A dedicated virtual machine or container with minimal privileges helps prevent direct system attacks or accidents, so the quoting program should move into one. Limiting internet access to an allowlist of domains, a fixed list of permitted sites, reduces exposure to malicious content. Here the allowlist would hold just the two supplier domains.